When a chess club's tournament app computes pairings for its Claude agent, the developer tags each reply with a freshly generated random identifier, as she does for her other background jobs. That identifier refers to nothing the agent asked for.

Claude Managed Agents ties a custom tool result (the output of a function your code ran) to its request through the request event itself. In the Java SDK, `.customToolUseId(...)` takes the id of the `agent.custom_tool_use` event, a string shaped like `"sevt_abc123"`:

```java
BetaManagedAgentsUserCustomToolResultEventParams.builder()
    .customToolUseId("sevt_abc123")
    .addTextContent("Round 3 pairings are ready.")
    .build()
```

The built event goes into `EventSendParams.builder().addEvent(...)` and out through `client.beta().sessions().events().send(...)`. Not every request gets a result. If `evaluated_permission` on the event is `deny`, nothing runs and nothing is sent, and an `ask` needs confirming before the pairing function runs.